# Code review: a custom IAM statement for an API key caller on Claude Platform on AWS

The author wants a principal that authenticates to Claude Platform on AWS with an API key to run inference and list workspaces. The policy's only statement is this:

```json
{
  "Effect": "Allow",
  "Action": [
    "aws-external-anthropic:CreateInference",
    "aws-external-anthropic:ListWorkspaces"
  ],
  "Resource": "arn:aws:aws-external-anthropic:*:*:workspace/*"
}
```

**Namespace: correct.** `aws-external-anthropic` is the IAM action prefix, and it doubles as the SigV4 service name. `CreateInference` on a workspace ARN is fine, since standard IAM syntax lets you allow or deny particular actions on particular workspaces.

**`ListWorkspaces`: wrong resource.** The action is account-scoped, and a workspace ARN has no effect on account-scoped actions. Move it to a `"Resource": "*"` statement.

**`CallWithBearerToken`: missing.** API key authentication needs it. As a route-less action in the authentication layer, it does not attach to a workspace ARN, so it belongs beside `ListWorkspaces`.

**STS actions: missing.** The gateway calls AWS STS under the caller's identity to fetch a JWT that it passes to Anthropic. Without both `sts:GetWebIdentityToken` and `sts:TagGetWebIdentityToken`, requests return a 403 `permission_error` naming the denied action. API key callers are not exempt.

Keep `CreateInference` where it is and add:

```json
[
  {
    "Effect": "Allow",
    "Action": [
      "aws-external-anthropic:ListWorkspaces",
      "aws-external-anthropic:CallWithBearerToken",
      "sts:TagGetWebIdentityToken"
    ],
    "Resource": "*"
  },
  {
    "Effect": "Allow",
    "Action": "sts:GetWebIdentityToken",
    "Resource": "*",
    "Condition": {
      "ForAnyValue:StringEquals": {
        "sts:IdentityTokenAudience": [
          "https://api.anthropic.com",
          "https://platform.claude.com"
        ]
      },
      "StringEquals": {
        "aws:CalledViaLast": "aws-external-anthropic.amazonaws.com"
      }
    }
  }
]
```

The condition block confines token requests to gateway calls that name an Anthropic audience, matching what `AnthropicFullAccess`, `AnthropicLimitedAccess` and `AnthropicReadOnlyAccess` do.